`BASH_DEFAULT_TIMEOUT_MS` raises the default command timeout in Claude Code. It matters in a non-interactive `claude -p` run because a subagent's long command moves to the background at its timeout, and the run can then exit with code 0 before the command finishes. Set the variable above the command's run time, for example five minutes:

```bash
BASH_DEFAULT_TIMEOUT_MS=300000 claude -p "<prompt>"
```

For a background subagent's command over 10 minutes, also raise the 10-minute background-work cap with `CLAUDE_CODE_PRINT_BG_WAIT_CEILING_MS`.